**Which Claude Managed Agents session statuses are billable for runtime?**

Only `running`. The $0.08 USD per session-hour charge does not accrue in these three statuses:

- `idle`, when the session is waiting for your next message or for a tool confirmation
- `rescheduling`
- `terminated`

Watch out for async tools. A tool call that is waiting on your answer doesn't always mean the session has gone `idle`. If the session uses async tools and other work is still in progress, it keeps the `running` status while that call waits, and runtime keeps adding up. To judge whether a pause is free, look at the session's status and not at whether you have been asked for something.